**Responding to "a comment that this page no longer shows"**

"This control's attestation has a comment that this page no longer shows for your organization" is a refusal message on the Security posture page in claude.ai. It calls for contacting your Anthropic account team first, before you clear the attestation. A reload does not end this refusal. Passing the save to a colleague is no remedy, because the refusal can apply to every member who can attest, including an Owner.